An administrator at a game studio wants her engineers on Fable 5.1 in Claude Code and no other Fable release. She listed `claude-fable-5` among the permitted models and then noticed someone working on Fable 5.2.

The cause is how `availableModels`, Claude Code's model allowlist in managed or policy settings, reads its entries. Each entry matches one of three things: a model family such as `sonnet`, a version prefix such as `claude-sonnet-4-5`, or a full model ID such as `claude-sonnet-4-5-20250929`. A version prefix also matches later IDs that extend it with another segment. Her `claude-fable-5` therefore permits Fable 5, Fable 5.1 and Fable 5.2. The longer entry `claude-fable-5-1` permits Fable 5.1 only:

```json
{
  "availableModels": ["claude-fable-5-1"]
}
```